**Q: I'm new to this and staring at the inventory file from single-agent-loop-kit. What values go in `invoked_by`, `returns` and `talks_to_user`, and how do I size a prompt?**

Anthropic's single-agent-loop-kit gives `invoked_by` four values. Use `handoff` when the agent takes over the conversation, `tool_call` when it returns to its caller, `pipeline` when it holds a fixed position in a sequence, and `entry` for the router or main agent.

The `returns` column is either `free_text` or `structured`. Mark `talks_to_user` as `yes` only if the agent's words reach the user without another agent rewriting them, so a subagent whose answer gets rephrased by the router does not qualify.

For the `prompt` column, record the path and a rough size in tokens. Dividing the character count by four is close enough.